To capture what is said in a Zoom meeting, a bot needs an object that the Meeting SDK can hand audio to, and it needs to register that object once it is in the meeting. The partner-built Zoom plugin for Claude, kept in the anthropics/knowledge-work-plugins repository, shows both steps in its meeting-bots guide. Registration is a `subscribe` call on the audio raw data helper, placed after the join. The object passed in is an `AudioRawDataDelegate`, a class derived from `IZoomSDKAudioRawDataDelegate`.

```cpp
GetAudioRawdataHelper()->subscribe(new AudioRawDataDelegate());
```